A construction firm's estimating team has five agents approved for a materials-pricing tool. One contractor's agent ran up unwanted queries, so the platform developer cut that agent off and assumed the contractor could no longer reach the tool.

The assumption is wrong. In self-hosted Claude Managed Agents, a workload authorization grant (beta) is a short-lived JWT that identifies the agent, not a user. The stop procedure follows the same line. Removing the MCP server's entries and toolsets, having the authorization server refuse the agent and its subagents and revoke their tokens, restarting the servers and revoking other vault credentials all stop the agent. They do not stop its author, who can use other agents that the authorization server allows.

Whoever can start or message an agent's sessions uses that agent's access, so the contractor still reaches the pricing tool through any of the other four agents whose sessions they can start or message.